**Which value switches memory off in TypeScript and Go?**

*Looking for an on/off boolean for memory on `EnvironmentWorker`. Don't see one.*

The switch is a special value of the sync interval. For self-hosted Claude Managed Agents (beta), set `memory_sync_interval` to `None` in Python, `memorySyncIntervalMs` to `null` in TypeScript, or `MemorySyncInterval` to `-1` in Go. A worker configured this way neither downloads nor syncs memory stores. Use it only on workers whose sessions attach no stores at all. If a session with stores attached lands on such a worker, it runs without them, while its system prompt still describes those stores to the agent. If what you want is only to stop deletions from reaching a store, leave memory on and use the deletions option instead.